If a project calls two different Claude models through the Claude API and both use prompt caching, one discount figure cannot safely be applied to both. Tokens read from the cache cost less than base input, but how much less varies from model to model. This model-dependent price is the cache-read rate, and a developer working out cost per task should take each model's value from the pricing page before multiplying.